**We're automating offboarding. When I delete a leaver from Claude Enterprise through the API, do we get their seat back, and what does the response look like?**

Yes. `DELETE /v1/organizations/users/{user_id}` in the Claude Enterprise Admin API removes the member from the organization, and any purchased seat they occupied goes back to the organization's pool. The call needs an Enterprise Admin API key with the `write:members` scope.

In the Python SDK the method is named `remove`:

```python
client = anthropic.Anthropic()

removed_user = client.organization.users.remove("user_01AbCdEfGhIjKlMnOpQrSt")

print(f"id: {removed_user.id}")
```

The response confirms which member was removed:

```json
{
  "type": "user_deleted",
  "id": "user_01AbCdEfGhIjKlMnOpQrSt"
}
```

Members with an administrative role can't be removed this way, and removals return 400 if your identity provider manages membership (SCIM).